**What does adding `--mode error` change in the thinking probe's self-test? Do I need a different script?**

It's the same script and the same base command; only the expected outcome of the edited replay changes. The self-test mints a thinking block on a preserved-thinking model (Claude Mythos 5.2, for example) and later resends it after changing the first user message.

```text
python3 shared/preserved-thinking-migration/drop_block_probe.py --self-test --model <the target model id> --yes
python3 shared/preserved-thinking-migration/drop_block_probe.py --self-test --model <the target model id> --yes --mode error
```

With the first line, the edited replay should come back with a `thinking_dropped` entry in `input_transformations`. With the second, it should be rejected with a 400. Each run makes three short billed requests, so use a test key and never production traffic.